Marcus owns a landscaping company and started paying for ads this spring. He can see clicks and spending, but he can't tell what the numbers mean for next week. Which campaign should get more money, and which should stop?

Hermoso AI's Hermoso Ads Reporting plugin for Claude includes a component for this question, called `campaign-analyst`. It reads a paid-ads account like an analyst would. It takes the last 14 days of campaign results from the user's connected ad accounts and turns them into four things: what to scale, what to pause, what to fix and what to test.

The window is 14 days, so Marcus gets a reading of his recent two weeks. Because the plugin is read-only, he carries out any pause or increase himself. It requires a Hermoso account, which is free to start.